An MGT agency account with quoting access is the prerequisite for quoting MGT small-business commercial insurance from inside Claude. Agents who hold such an account use the MGT credentials they already have when signing in. That sign-in gives them use of MGT Quoting, a plugin in the Claude marketplace meant only for licensed insurance professionals.